Gareth, a DevOps engineer at a game studio, uses Claude Platform on AWS. A colleague sent him a command for viewing an agent's history, but it points at `api.anthropic.com` with an API key, and Gareth has AWS credentials instead.

List Agent Versions (beta, Managed Agents) is available on Claude Platform on AWS through a regional host, with requests signed using AWS SigV4:

```bash
curl https://aws-external-anthropic.$AWS_REGION.api.aws/v1/agents/$AGENT_ID/versions \
    -H 'anthropic-version: 2026-10-21' \
    -H 'anthropic-beta: managed-agents-2026-04-01' \
    --aws-sigv4 "aws:amz:$AWS_REGION:aws-external-anthropic" \
    --user "$AWS_ACCESS_KEY_ID:$AWS_SECRET_ACCESS_KEY" \
    -H "x-amz-security-token: $AWS_SESSION_TOKEN" \
    -H "anthropic-workspace-id: $ANTHROPIC_AWS_WORKSPACE_ID"
```

The region appears twice, in the host name and in the `--aws-sigv4` string. His access key ID and secret go in `--user`, the session token goes in `x-amz-security-token`, and the workspace ID goes in the `anthropic-workspace-id` header. The path after the host stays `/v1/agents/$AGENT_ID/versions`.